Five kinds of warning sign deserve probing in a due diligence meeting. Items may be missing from the data room, accounting treatments may look unusual, and the management team may have gaps or recent departures. There may be signals of customer concentration or churn, or the financials and the confidential information memorandum (CIM) may contain inconsistencies. Claude flags these from what is known about the target in Step 4 of dd-meeting-prep, a private-equity skill published by Anthropic.